**Our MCP server wants both an agent token and a vault credential. How much of that can I test myself?**

Part of it. On self-hosted Claude Managed Agents, `cma-server check-gateway` probes a receiver (an MCP server or gateway) with agent tokens, the signed JWTs that name an agent. It never attaches a vault credential. When the receiver won't list tools without that credential, every run fails, so test that receiver in a session instead.

One question stays open after both tests: does the receiver turn away a request that carries the vault credential but no agent token? The command doesn't show that, and a session doesn't either. Ask the person who owns the receiver to confirm it.